The MXC backend of the Anthropic Sandbox Runtime (srt), which is experimental and Windows-only, lets sandboxed programs open windows on the desktop. UI is on for every command, because with it off any program that loads `user32` or `gdi32` fails at startup with `0xC0000142`. That group includes PowerShell, git, node and most other tools. Clipboard access and input injection stay blocked. The open desktop access is one of the backend's known limitations.